Custom data retention on the Claude Enterprise plan, the feature that limits how long Claude stores chats and projects, counts time from the last observed activity. For a chat, that activity is the last message in the conversation, so the retention period starts at the time of that message. A custom retention period set for projects supersedes the custom period set for chats.